A Client ID and a Client Secret are the two values a user must copy before adding Asana's V2 MCP server to Claude Code for the Asana plugin. They belong to an Asana OAuth app that the user creates, and that app needs `http://localhost:8080/callback` entered exactly as its Redirect URL in the OAuth settings. All of this is done in the Asana developer console, found at `https://app.asana.com/0/my-apps`.